# Code review: a shared environment helper for Claude Desktop on 3P

This shell script is the `envHelper` for two `stdio` (local command) entries in Claude Desktop on 3P's `managedMcpServers` list. An environment helper prints variables as JSON for the server it starts. The submitted version:

```sh
#!/bin/sh
TOKEN=$(/opt/acme/get-token $CLAUDE_CODE_MCP_SERVER_NAME "$1")
[ -n "$TOKEN" ] && echo "{\"API_TOKEN\":\"$TOKEN\"}"
exit 0
```

**The server name is forwarded unquoted.** `CLAUDE_CODE_MCP_SERVER_NAME` normally carries the entry's `name`, which lets one script handle several servers. It belongs in double quotes, compared with known names, and never handed to another command.

**An empty token exits successfully.** The script should fail when a value is empty; a failing helper stops the server from starting. Printing nothing is itself a failure, so a server that needs no variables gets `{}`.

**The argument is assumed to exist.** `$1` comes from `envHelperArgs`, a string array passed in order. A version that does not know that setting passes no arguments, so the script must fail when one is missing.

The revision:

```sh
#!/bin/sh
case "$CLAUDE_CODE_MCP_SERVER_NAME" in
  tickets)
    [ -n "$1" ] || exit 1
    TOKEN=$(/opt/acme/get-token "$1") || exit 1
    [ -n "$TOKEN" ] || exit 1
    printf '{"API_TOKEN":"%s"}\n' "$TOKEN" ;;
  docs) echo '{}' ;;
  *) exit 1 ;;
esac
```

The `tickets` entry sets `"envHelperArgs": ["staging"]`. Arguments cannot be empty or include a double quote, a percent sign or a control character, and secrets stay out of them, since the app log and other processes on the device can see them. If a bootstrap server delivers `envHelperArgs`, the user must approve it unless machine-scoped device management set that server's address, and `trustBootstrapDelivery` overrides that default.